Rebuilding how a company actually runs is a bigger unlock than racing to build AI products, one founder argued, noting that far fewer companies attempt it. He said operating as an AI-native company increases his firm's velocity and lets it help customers stop attacks at machine speed. The claim belongs to Artemis Security's co-founder and CEO, Shachar Hirshberg, and appears under the "Automate the tedium" principle of "The Claude Code guide for startups," dated August 20, 2026.